**Install fails with `has no git tag satisfying`. What's wrong?**

Your Claude Code plugin depends on another plugin with a version range, that dependency lives in its own repository, and none of the repository's release tags fall inside the range. For a dependency named `secrets-vault`, the message contains:

```
Dependency "secrets-vault@your-marketplace" has no git tag satisfying
```

When the dependency has its own repository, Claude Code fails the install instead of falling back to another copy. Constraints resolve against tags named `<plugin-name>--v<version>`, such as `secrets-vault--v2.1.0`, so either the dependency's author needs to tag a release in your range, for example with `claude plugin tag --push`, or your plugin's range needs to cover a release that is already tagged.